**I assumed the more I put in my root CLAUDE.md, the better Claude Code would do in our huge codebase. Right?**

That assumption is mistaken, according to Anthropic's guidance on Claude Code in large codebases. How much Claude can help is bounded by its ability to find the right context, and the problem runs in both directions: loading too much context into every session degrades performance, and supplying too little leaves Claude to navigate blind. Anthropic recommends keeping CLAUDE.md files, the context files Claude reads automatically, lean and layered. Claude loads them additively as it moves through the codebase. The root file should carry the big picture in the form of pointers and critical gotchas only, since anything more drifts into noise, and subdirectory files should hold local conventions.